**Q: I run a small shop and my accountant likes short documents. If Claude closes my month with the Small Business plugin, how long is the PDF and what goes in it?**

A: It is a single page. The `month-end-prep` skill in Anthropic's Small Business plugin names it `close-packet-[YYYY-MM]-summary.pdf` and specifies four parts. The month and the business name sit at the top. The key figures are revenue, gross margin % and net income. The page also carries the P&L narrative written in Step 7, a plain-English summary of the month's profit and loss that aims for 150–250 words. Finally, it gives the count of open action items, if any remain. The itemized flags themselves are listed in the `Action Items` sheet of the companion workbook.